**Questions and answers about `/discord:access` and the Discord plugin**

*Which command manages access in the Discord plugin for Claude Code?*
The command is `/discord:access`. The plugin's marketplace listing directs users to it with the words "Manage pairing, allowlists, and policy via /discord:access."

*What can be managed with that command?*
Three things are named for it. Pairing is the first, allowlists are the second, and policy is the third. All three are handled through the same slash command.

*What does the plugin that supplies this command do?*
It gives Claude Code a Discord channel. The listing calls the plugin a messaging bridge, so its job is to link Discord messaging with Claude Code.

*Does the listing say access control is included?*
Yes. It describes the bridge as having "built-in access control," which means the controls ship as part of the Discord plugin, and `/discord:access` is where they are managed.

*Where is the plugin listed?*
It appears under the name Discord in the Claude plugin marketplace on claude.com. That page offers a link to view the plugin's source and showed 32,323 installs at the time it was recorded.